**No polling fallback for Zoom RTMS bots**

A bot cannot poll Zoom as a substitute for being notified that Real-Time Media Streams (RTMS) have begun. The RTMS bot example in the partner-built Zoom plugin for Claude states the rule as "No webhook = RTMS unavailable" and prescribes aborting when the notification does not come. The webhook in question is `meeting.rtms_started`, and the example's usage code logs the abort:

```javascript
try {
    const rtmsInfo = await waitForRTMSWebhook(MEETING_UUID);
    await connectToRTMS(rtmsInfo);
} catch (error) {
    console.error('[RTMS] ABORT:', error.message);
}
```